If your organizations already take part in Anthropic access programs, list them for Anthropic support or your Anthropic account team when you seek Enterprise Frontier Safeguards (EFS) on Claude Platform on AWS. The reason is that certain programs are incompatible with the EFS beta. Not every program conflicts with it. The one named as working alongside EFS is the Cyber Verification Program.